`sandbox.network.allowedDomains` in Claude Code, which pre-allows outbound hosts for sandboxed commands, treats an entry without a wildcard as an exact host name. The entry `bitbucket.org` therefore doesn't match `ssh.bitbucket.org`, which is Bitbucket Cloud's SSH host. Matching a domain along with its subdomains takes two entries, the plain name and the wildcard form:

```json
{
  "sandbox": {
    "network": {
      "allowedDomains": ["example.com", "*.example.com"]
    }
  }
}
```